Samir, a data analyst who rarely uses Git, has a tested Claude plugin and an empty repository on github.com. He's unsure which folder to run the commands in, and he wants the plugin's files at the top of the repository page.

Anthropic's directory reads plugins from repositories on github.com, so he pushes the plugin folder there. He runs the commands from inside the plugin folder, which here is `expense-reports`:

```bash
git init -b main
git add .
git commit -m "Add the expense-reports plugin"
git remote add origin https://github.com/example-corp/expense-reports.git
git push -u origin main
```

He replaces `example-corp/expense-reports` with his own owner and repository name. After the push, the repository's page shows `.claude-plugin/`, `skills/`, and the other plugin files at the repository root. The repository must be public before a directory listing goes live.